Consistent brand voice is among the indicators that Anthropic's customer support agent guide lists for automating parts of customer support with Claude. A developer can instruct Claude to represent a brand's tone and values consistently in its conversations with customers. The contrast is with human agents, whose communication styles might vary from one person to another.